"Comment Period Tracker" is the default view produced by the `comments` skill in Anthropic's regulatory-legal plugin (claude-for-legal repository). It has three sections. The first lists deadlines falling in under 14 days, and the second lists open periods with more than 14 days left; both use the same columns. The third shows recently decided items with their rationale.

```markdown
| ID | Regulation | Deadline | Days left | Decision | Owner |
```

A closing line gives two counts:

```markdown
**Total open:** [N]  **Undecided with deadline <30 days:** [N]
```